Migration and modernization specialists are purpose-built agents for specific technology transitions, as described in Anthropic's guide "Scaling agentic coding across your organization" (insights as of August 2025). The guide's example is a legacy-to-cloud agent. Anthropic says it might understand an organization's existing mainframe COBOL patterns and systematically convert them to containerized microservices, maintaining business logic while updating the architecture.